**`user_profile_not_billable` and how the customer pays Anthropic**

Eligibility is one thing that `403 user_profile_not_billable` can point to in Claude Platform OAuth linked billing (beta). To be billed for your app's Claude API requests, a customer's organization must pay Anthropic directly. Linking doesn't always enforce this: some organizations billed through a cloud marketplace can complete the link, after which every request billed to them returns the error. As the app developer, you have no view of the organization's status, so the way to confirm this cause is to ask the customer how their organization pays for Claude API usage.